**Q: Can something a member types into a search box end up outside our customer-managed key on Claude Enterprise? And can Anthropic hold on to anything under its own key?**

Both are possible. With a customer-managed encryption key (CMEK) on Claude Enterprise, some searches send the typed terms in the request URL, so those terms might be recorded in logs outside your key. Examples include search boxes that look up projects, artifacts or members by name, and chat search in Claude for iOS earlier than 1.260916 or Claude for Android earlier than 1.261123. Updating those apps keeps chat search terms out of the URL.

Separately, Anthropic can preserve specific records in three narrow cases. Those preserved records are encrypted with Anthropic's key and not with yours.